**Q: For the revenue breakdowns in an initiating-coverage report, I figured product and geography would both be stacked bars for consistency. Is that what the skill wants?**

Not quite. The chart-type guide in Task 4 (Chart Generation) of the initiating-coverage skill, in anthropics/financial-services, treats them differently. Revenue by product is a stacked area chart, a type also assigned to market size composition. Revenue by geography is a stacked bar chart, which the guide also uses for quarterly breakdowns. Line charts go to time-series trends such as revenue, margins and stock price. Heatmaps are for DCF (discounted cash flow) sensitivity and correlation matrices. The file names reflect the split: `chart_03_revenue_by_product_stacked_area.png` and `chart_04_revenue_by_geography_stacked_bar.png`.